# Briefing: where data goes in a clinical-trial-forecast run

**Subject.** Clinical Trial Forecast (plugin ID `clinical-trial-forecast@life-sciences`) is a skill in Anthropic's anthropics/life-sciences repository. A user supplies a trial's NCT id, a question and a folder of source files. Agents in Claude Science return a probability of success, a cited report and the simulation model behind the number.

**Destinations.** The skill's README names three places that receive data:

1. *The run folder.* This is the directory the user makes for one trial. The skill's scripts write their files there in plain, unencrypted form.
2. *Anthropic.* What the agents read during the run is sent to Anthropic.
3. *Web searches and connectors.* Any web search or connector that the user allows receives the agents' queries.

**Controls that are not enforced.** The run request includes this line:

```
Data access allowed: files only
```

That setting is an instruction to the agents and nothing more. The same holds for the rule that the user's question and background stay away from the steps that search the web. Neither has an enforcement mechanism behind it.

**Steps the README gives for certainty.** Research connectors should be turned off in Claude Science under Settings > Connectors. If the background is sensitive, the optional field in the request should be left as none:

```
BACKGROUND (confidential, supplied by the person; optional)
none
```

**License.** The skill is released under Apache 2.0, and the terms are in its `LICENSE.txt` file.